**Questions and answers: checking Jira after webhook deliveries fail**

These answers draw on the Jira Cloud endpoint reference in the jira-api skill, which belongs to the jira plugin of anthropics/claude-tag-plugins.

*How does an app see which webhook deliveries did not arrive?*
It calls `GET /rest/api/3/webhook/failed`, which lists recent failed deliveries.

*How can it look up the issues touched during that period?*
One approach is a search in JQL, Jira's issue query language, that compares the `updated` clause with a date:

```
project = PROJ AND updated >= -4h
```

`PROJ` is a placeholder project key.

*Which date forms can appear in such a query?*
Relative date math is written as `-4h`, `-1d` or `-1w`. A fixed date looks like `2025-06-01`, and a date with a time of day is quoted, as in `"2025/06/01 14:30"`.

*Which operators bound a time window?*
The ordering comparisons are `>`, `>=`, `<` and `<=`, alongside `=` and `!=`.

```
updated >= "2025/06/01 14:30" AND updated <= -1d
```

*What other operators are there?*
Lists of values use `IN` and `NOT IN`. The `~` operator means contains, and `!~` is also available. Missing values are tested with `IS EMPTY` and `IS NOT EMPTY`. The remaining four are `WAS`, `WAS IN`, `WAS NOT IN` and `CHANGED`.

*Where is the query sent?*
It goes to `/rest/api/3/search/jql` by `GET` or `POST`, and it must contain at least one filter clause.